`archive` is the single form-data body parameter of Validate Plugin Marketplace Archive, a Plugins API endpoint for Claude Enterprise organizations. It is a file part, sent with a filename, holding a `.zip` of the marketplace directory that is DEFLATE- or STORE-compressed and at most 32 MB. The contents may sit at the root or inside one wrapping folder, as a Git host's download produces. A missing filename, a second archive part, or any other form field gives a 400; a larger archive gives a 413. In curl, the part is written as:

```bash
-F 'archive=@/path/to/archive'
```